**Migrating `claude-opus-4-8` to Claude Fable 5.2**

Claude Opus 4.8 code follows the same migration steps to Claude Fable 5.2 as Claude Opus 5 code, with `claude-opus-4-8` as the model ID being replaced. The two Opus models both accept `thinking: {type: "disabled"}`, forced tool choice and the `computer_20251124` tool. Both return text between tool calls as `text` blocks, and both are available under legacy zero data retention (Legacy ZDR). Claude Opus 4.8 and earlier models need some further changes, and those win wherever they differ from the Claude Opus 5 steps.